**When a self-hosted sandbox is deleted and when it is suspended**

A self-hosted sandbox for Claude Managed Agents is deleted if its session has ended and suspended otherwise, and the `cma-dispatcher` pod makes that choice when the worker exits. The worker is this command, serving that single session on a `/workspace` volume:

```sh
ant beta:worker run
```

The container that runs it does so as another user and has no access to the pod's proof of identity, whether that is the service-account token or the per-sandbox random nonce. Its name in the pod is `worker`.